Every experiment a principal investigator sketches runs into the same obstacle: the tissue her lab chose resists genetic manipulation. She wonders whether her question has to be asked in that tissue at all.

The risk assessment skill in Anthropic's Bio-Research plugin puts this as a strategy named "Change the System". Its question is: "Is there a different biological system with similar scientific value but lower technical risk?" Both conditions matter, so the replacement must be worth studying as well as easier to work in. Technical risk concerns whether technology can do what the project needs.

In the skill's example, drawn from a lecture, the original system is intestinal epithelium, which is hard to manipulate genetically. The alternative is liver, where easier genetic manipulation options exist. The skill's worked example has that switch improving the validation timeline from 30 to 18 months.